**Getting the ID for an end customer**

Before a platform's requests can name a particular end customer, the platform needs an ID that stands for that customer. It obtains the ID by registering the customer as a user profile, and afterwards includes the ID on the requests made on the customer's behalf. In the beta User Profiles API documented on platform.claude.com, the registration is a `POST` to the collection path, an operation called Create User Profile:

```
POST /v1/user_profiles
```